"Which helper do I address this reply to?" asked a developer building a film-festival scheduling tool. A helper agent had asked permission to move a screening, the request had arrived on the main stream, and she was trying to fit the helper's thread ID into her answer.

In a Claude Managed Agents (beta) multiagent session, the reply needs no thread ID. A subagent's request is cross-posted to the primary thread with `session_thread_id` showing its origin, but the server routes the answer by the call's own ID. An approval is a `user.tool_confirmation` carrying `tool_use_id`. A custom tool's output is a `user.custom_tool_result` carrying `custom_tool_use_id`. In Python, with `event` as the tool-use event:

```python
client.beta.sessions.events.send(session.id, events=[{
    "type": "user.tool_confirmation",
    "tool_use_id": event.id,
    "result": "allow",  # or "deny"
}])
```

`session_thread_id` is not sent back.